**A clean report, then a skipped plugin**

A plugin can come through a validation report without any error and then be skipped or fail when its marketplace synchronizes in a Claude Enterprise organization. The reason is coverage. Only the opening content checks of a synchronization are applied beforehand, and content scanning is not among them, so files the scan cannot check produce no error at that stage. This limit applies to both marketplace validation endpoints of the Plugins API, `validate_repository` and `validate_archive`.